**Copy or renew after a tunnel backup comes back**

A server certificate restored from a `data/` backup can already be expired, so a Docker Compose MCP tunnel in Claude Enterprise needs it updated. Anyone using their own server certificate copies the current one. Otherwise, an added host takes a copy from the first host. That leaves the first host itself, which renews by running the `renew-cert` command in its deployment directory:

```bash
docker compose run --rm -T setup renew-cert --output=dir:/data --renew-before=720h
```